**We'd like to publish to the MCP Registry from a `pull_request_target` workflow that checks out the PR's code. Our environment is limited to `main`, so that's safe?**

It isn't; never publish that way. The `pull_request_target` trigger in GitHub Actions runs in the base repository's context with your secrets available. If the workflow checks out the PR-head code, an untrusted pull request from a fork could exfiltrate your MCP Registry token. Environment branch rules don't help, because the ref is still your base branch and passes the rule. Of the environment protections, only required reviewers guard against this. The example workflows for the registry, which is in preview, trigger on pushed version tags matching `v*` instead.